Before archiving a workspace on Claude Platform, check which Developer API keys depend on it. Archiving ends the legacy workspace keys created there, along with any personal or service account key scoped to that one workspace. Other changes end keys too. An owner who leaves or is removed from the organization takes their personal keys out of service, and an archived service account does the same to its service account keys. Losing access to a workspace ends the owner's personal or service account key if the key is scoped to that workspace.